On a Monday morning, a software team lead named Dana finds that the add-ons her developers rely on in the Claude desktop app have stopped working. Her company is on a Team plan, and Skills are switched off for the organization.

That setting is the cause. A claude.com changelog entry states that on both Team and Enterprise plans, if Skills are off for an organization, plugins are now blocked in the desktop app too. The block includes Cowork and the Code tab.

To keep plugins working, an owner of the organization turns on Skills in Organization settings. Dana is not an owner, so she asks the person who is to make the change. A Help Center article has the steps.